**Clicking in place, with or without modifiers**

When a click call arrives with no position, your application should click wherever the cursor already is. When it arrives with `shift`, `ctrl`, `alt`, `super` or a joined form such as `ctrl+shift`, press those keys for that single click and release them afterward; `super` means the Command or Windows key. A timed hold is a separate member, `hold_key`. For a shift+click at one point, the input is:

```json
{"coordinate": [500, 300], "text": "shift"}
```

Both fields are optional across `left_click`, `right_click`, `middle_click`, `double_click` and `triple_click` in Claude API computer use (`computer_toolset_20260801`).